The competitor comparison step of `/seo-audit`, a skill in Anthropic's marketing plugin, compares each competitor on seven dimensions. These are keyword overlap, keyword gaps (terms the competitor ranks for that the user does not), domain authority signals (backlink profiles, referring domains, content depth), content depth (average content length, topic coverage breadth, publishing frequency), backlink profile observations, ownership of SERP (search engine results page) features, and technical advantages such as site speed, mobile experience and structured data usage.